**Why do some years on the initiating-coverage geography chart end in "E"?**

The "E" suffix flags projected years. In the revenue-by-geography stacked bar chart from Task 4 (Chart Generation) of the initiating-coverage skill, in Anthropic's anthropics/financial-services repository, the example labels 2020 through 2024 as plain years and 2025E through 2029E as projections. The labels are strings applied to the x-axis ticks, tilted 45 degrees and right-aligned:

```python
years_labels = ['2020', '2021', '2022', '2023', '2024',
                '2025E', '2026E', '2027E', '2028E', '2029E']
x = np.arange(len(years_labels))
ax.set_xticks(x)
ax.set_xticklabels(years_labels, rotation=45, ha='right')
```

The same convention appears in the chart's title, which gives the range as 2020-2029E.